**Is the Access Transparency transparency log GA, and do I have to set one up?**

It is not generally available yet. The transparency log, the tamper-evident record of Access Transparency events that you read through the Claude Compliance API, is in beta. During the beta its endpoints and the shapes of its responses can change, so expect that an integration may need updates.

The log is not a standalone product either. It belongs to Access Transparency, which is offered to eligible customers. You don't host or maintain it yourself: after Access Transparency is enabled for your organization, Anthropic maintains the log for you.